When a Rust application uses structured outputs with the Claude API, the JSON schema can come from types that the application already defines. The Anthropic Rust SDK, which is in beta, provides this derivation as an optional piece of the `anthropic` crate. The Cargo feature responsible is `schemars`, and `cargo add anthropic --features schemars` is the command that switches it on.